**Member** is one of the **Group by** choices on the **Breakdown** tab (beta) of **Analytics** in the Claude government organization admin portal. With that grouping applied, the tab lists every member who has usage in the chosen days. The **Top users** table is narrower: it names up to 100 users individually, and past that it only notes how many more are not listed.